An online auction house wants Claude to draft lot descriptions during its busiest consignment week. The engineer reads the Claude API's published limits as reserved throughput, then notices that the projected load is higher than those numbers anyway.

Both points need adjusting. The published figures are the standard limits for each usage tier, and they state the maximum allowed usage. They are not guaranteed minimums, so the engineer cannot treat them as capacity set aside for the auction house. Their purpose is to reduce unintentional overspend and to distribute resources fairly among users.

The standard figures also need not be final. An organization that needs more than its tier's standard limits can request higher limits. The engineer can compare the projection with the current limits on the Claude Console's Rate limits page (`platform.claude.com/spending/rate-limits`) and make that request before consignment week.